**How much of the speed-up came from the bill?**

Pre-warming and a longer cache duration are billed, so a Claude API configuration that uses them may be both faster and dearer. Shown by itself, it hides what the other changes achieved. Two configurations answer the question together. First comes the strongest one costing no more than the workload does today; its improvement needed no added spending. Beside it stands the strongest one inside the cost limit, and the gap between them is the return on the additional money.